Suppose an agent has access to a catalog of a thousand tools but needs only a few of them to answer one message. Loading all thousand definitions up front is not required on Claude Platform. Claude 4.5 and later models can instead search the catalog when a need arises and load just the matching tools into the context window. The feature that provides this discover-then-load behavior is called the tool search tool.